A DevOps engineer, Dmitri, already has a shell script that prints exactly the line he wants at the bottom of Claude Code. He prefers wiring it up by hand over having anything generated for him.

That line is the Claude Code status line, and manual configuration takes a single field. Dmitri adds `statusLine` either to his user settings in `~/.claude/settings.json`, where `~` is his home directory, or to project settings. Inside it, `type` is set to `"command"`, meaning "run this shell command", and `command` points to a script path or holds an inline shell command:

```json
{
  "statusLine": {
    "type": "command",
    "command": "~/.claude/statusline.sh"
  }
}
```

Claude Code passes JSON session data to the script on stdin and displays what it prints. The script should be executable, which `chmod +x ~/.claude/statusline.sh` takes care of.